Portability across clouds narrows the model choice for Claude's computer use tool (desktop control over the Messages API) to six models. A product might run on Amazon Bedrock, Amazon Bedrock (bedrock-runtime), Claude Platform on AWS, Anthropic managed or Google managed Google Cloud, Microsoft Foundry hosted on Azure or on Anthropic, and the Claude API itself. The models with available, non-beta status on all eight are three Opus models (Claude Opus 5.5, Opus 5, Opus 4.8), two Sonnet models (Claude Sonnet 5.5, Sonnet 5) and Claude Haiku 5.5.